An exit code is the wrong thing to read when checking how the Claude Platform `ant` CLI is authenticated. The status command performs no health check and only reports state, so don't script against its exit status. Read the printed rows instead. Under `Credentials`, a line such as `(active) * Profile (user_oauth) [via active_config]` followed by an `sk-ant-oat01-` token names the source that won. Under `Workspace`, the `(active) *` line names the workspace that won. Both sections come from `ant auth status`.